The icd10-cm-skill in Anthropic's Claude for Healthcare plugin tells Claude never to output a bare category. J45, F32, E11 and N20 alone are not billable codes, so every ICD-10-CM code must be carried to its full billable length. The skill also requires using the documentation when it is specific: "Acute on chronic systolic heart failure" is I50.23, not I50.9. In its words, "Under-coding documented detail loses exactly as much as over-inferring."